**Why a Claude Managed Agents sandbox tries `1.1.1.1` and `/etc/resolv.conf` servers**

Connections to `1.1.1.1` and `2606:4700:4700::1111` on TCP ports 53, 80 and 443 are how a self-hosted Claude Managed Agents sandbox pod on Kubernetes tests for internet access that should be blocked. It makes them when `egress.mode` is `gateway` or `closed`. Under `closed` alone, it also tries TCP port 53 on the cluster DNS servers listed in its `/etc/resolv.conf`. Success at any of these stops the sandbox from starting, since all belong to its startup checks.